**Self-test: true or false on Entra issuers and lifetimes for AKS**

These statements concern Azure Kubernetes Service (AKS) pods that reach the Claude API through Entra Workload Identity. The *federation issuer* is Anthropic's record of your Microsoft Entra tenant, and the *federation rule* matches a token's claims to a service account.

**1. The Claude Console wizard's Token issuer selector can stay on its default for v2.0 tokens.**
False. The default is v1, intended for tenants whose existing registrations emit v1.0 tokens. Choose **v2.0 (login.microsoftonline.com)**, which corresponds to `"issuer_url": "https://login.microsoftonline.com/<TENANT_ID>/v2.0"`.

**2. The wizard's `max_jwt_lifetime_seconds` of `7500` is enough for default AKS tokens.**
True. It is a little over 2 hours, and `client_credentials` tokens default to 60 to 90 minutes.

**3. That value is always enough.**
False. Continuous Access Evaluation (CAE) or a tenant token-lifetime policy can stretch `exp` minus `iat` beyond 7,500 seconds. The result is an opaque `401` `authentication_error` (`Authentication failed`) until you raise the value on the **Issuers** tab of the Workload identity page.

**4. Raising the rule's `"token_lifetime_seconds": 600` fixes that failure.**
False. That field sets the lifetime of the Anthropic access token returned by the exchange, which the Anthropic SDK refreshes. It says nothing about the Entra token.

**5. One issuer value can serve AKS pods and managed identity workloads in the same tenant.**
True. Use `86400`, which covers both paths.

**6. A larger accepted lifetime has no downside.**
False. A leaked Entra token stays exchangeable for longer. A tight match on `oid`, the managed identity's object ID, limits which identities can exchange a token, and the response to a leak is to disable the federation rule.